Between night shifts at the hospital, Amara has been talking with Claude about redoing her bathroom. The plan is settled, but she keeps putting off the next step, which is choosing someone to do the work. She does not want to close the chat and start over somewhere else.

According to its listing in the Claude marketplace, the Thumbtack plugin for Claude addresses this gap between planning and hiring. The listing says that users can browse recommendations and connect with the right pro, its word for a local professional, and that this makes it "easier to go from project planning to hiring without leaving the conversation." Because Thumbtack is integrated into Claude, Amara can add the plugin, browse the recommendations inside Claude, and connect from there with the pro who suits her bathroom project.